**Q: If we use the Claude Platform on AWS, I assume new features and betas reach us some time after the direct API gets them. Is that right?**

No. Anthropic's May 11, 2026 announcement of the Claude Platform on AWS says all new features and betas ship on it the same day they go live on the native Claude API. According to Anthropic, the offering brought the full set of Claude API features to AWS customers for the first time. The same-day promise covers betas as well as other new features. It applies to the Claude Platform on AWS, which Anthropic operates; Claude on Amazon Bedrock is a separate path that differs in which features are available.